**Q: I put `build/index.js` as the path to my MCP server in the Claude for Desktop config. I'm on Windows. Is a relative path like that okay?**

No. The server path in `claude_desktop_config.json`, where Claude for Desktop lists its Model Context Protocol servers, must be absolute. Running `cd` in Windows Command Prompt shows it, and `pwd` does the same on macOS or Linux. On Windows, the path inside the JSON also needs double backslashes (`\\`) or forward slashes (`/`). A Node server named "weather" looks like this:

```json
{
  "mcpServers": {
    "weather": {
      "command": "node",
      "args": [
        "C:\\ABSOLUTE\\PATH\\TO\\PARENT\\FOLDER\\weather\\build\\index.js"
      ]
    }
  }
}
```